Hallucination in Claude, Anthropic's AI assistant, can take the form of ungrounded quotes. Claude can display a quote that looks authoritative or sounds convincing but is not grounded in fact. The pattern extends beyond quotations, since Claude can write things that look correct and are nonetheless very mistaken. Hallucination here means the occasional production of incorrect or misleading responses.